Six built-in browser keys of Claude Desktop on 3P (third-party deployments) split into two groups with respect to the Admin Console, where an organization can configure Claude Desktop. `builtinBrowserDefaultDomainPolicy`, `builtinBrowserAllowedDomains`, and `builtinBrowserBlockedDomains`, which govern the sites Claude may use, are set automatically there. `builtinBrowserDataImportEnabled`, `builtinBrowserSignInCodesEnabled`, and `builtinBrowserClientCertificateHosts`, which cover cookie import, one-time sign-in codes, and client certificates, are not available in the Admin Console.